**Where ID-JAG is defined**

ID-JAG (Identity Assertion JWT Authorization Grant) is the token that a Model Context Protocol (MCP) client obtains from an enterprise identity provider under the Enterprise-Managed Authorization extension. Its definition comes from the IETF OAuth working group, in draft-ietf-oauth-identity-assertion-authz-grant. Implementations track different revisions of that draft, so each vendor's documentation needs to be checked for the revision that the product targets.